**Doesn't `web_search` in Claude Managed Agents cover all web access? `web_fetch` looks redundant to me.**

They do different jobs. Within `agent_toolset_20260401`, the prebuilt toolset of Claude Managed Agents, `web_search` searches the web for information and is the tool for finding pages. `web_fetch` fetches content from a URL and is the tool for reading that URL.

Enable whichever matches the work. An agent that must discover pages needs `web_search`, one that must read an address needs `web_fetch`, and a research agent that does both needs the pair:

```json
"configs": [
  { "name": "web_search", "enabled": true },
  { "name": "web_fetch", "enabled": true }
]
```

The recommended starting point has both disabled, so turn each on only when the job needs it.